Lena has a half-formed idea for the Model Context Protocol (MCP) and wants to hear reactions before she spends a weekend on a full write-up. She also wonders whether a long discussion post could simply count as the proposal.

SEP-1850, the MCP process proposal created 2025-11-20, allows the first and rules out the second. Contributors may open a GitHub Issue for early discussion, and doing so is optional. The authoritative text of a SEP, MCP's term for a proposal, lives in the `seps/` directory of the specification repository.

Lena opens an issue to gather opinions. When she is ready, she drafts `seps/0000-{slug}.md`, opens a pull request, and adds a link from the issue to the file, as issues should link to the relevant file once a pull request exists. SEP-1850 is Final and preserved as a historical record.